Marisol maintains a recipe website on weekends. Each Sunday night she pasted her Claude Code conversation into a notes file so that she could explain the half-finished work again the following Saturday.

Claude Code already keeps that record as a session: a saved conversation tied to a project directory. Claude Code stores the session locally while she works, so the notes file is unnecessary. A saved session serves three purposes. She can resume where she left off, branch to try a different approach, or switch between tasks.

On Saturday she opens a terminal in the website's folder and runs:

```bash
claude --continue
```

That command reopens the most recent session in the current directory. If she wants an older conversation instead, `claude --resume` opens the session picker, where she can choose one.